**Q: As the person who hands out Google Cloud access, I'd like to know when a Terraform user of Claude really needs an admin role and when they don't.**

On Claude Models on Google Cloud (Anthropic managed), the Anthropic Terraform provider authenticates with Application Default Credentials, so the account behind those credentials is the one you grant access to. Every such account needs an IAM role on the project.

The admin role matters for resources that act on the whole organization. Those require `roles/claude.admin`, and `anthropic_workspace` and `anthropic_external_key` are two examples. A practical way to decide is to read the configuration that the person will run with `platform = "google_cloud"`. If it manages organization-wide resources like those two, the account needs `roles/claude.admin`.